A CSV prepared for an HR report with Anthropic's human-resources plugin is more useful when it carries certain columns. Employee name or ID, department and team help, as do title, level, location, start date and manager. An end date belongs there where applicable, compensation where relevant, and demographics when a diversity report is wanted and the data is available. Describing the data instead of uploading a file is also accepted by people-report, the knowledge-work-plugins skill that suggests these fields.